**Seeing more than one ending in a Claude Agent SDK stream**

Code that assumes a `query()` call ends with exactly one closing message can be surprised in the Claude Agent SDK. If the application sends several user turns through one call, which is streaming input mode, every turn closes with its own message. If it uses single message input mode, an extra one may arrive when a background command or a subagent is still working after the last turn. Outside those two cases there is just one. The message in question is the `result` message.